An engineering director at a mid-sized logistics firm is preparing a proposal for an AI coding assistant, and her CFO wants to know whether any large company has put one in front of more than a thousand developers at once. She needs a real example with a number attached.

Anthropic's customer case study on Stripe gives one. According to the case study, Stripe deployed Claude Code company-wide to 1,370 engineers. The rollout used a zero-configuration setup, which means the tool works immediately on every developer's machine with nothing to set up first. Stripe designed it this way because its developer infrastructure team holds that engineers shouldn't spend time reading manuals or figuring out ideal configurations. That team takes on the complexity so developers can focus on building.